Picture three tools on one Claude Managed Agents (beta) agent. The first is ordinary, with no special requirement. The second must never run until a person has approved that specific call. The third comes from an MCP server that you trust and want to run without confirmation. The matching permission policies are `auto` for the first, as for most tools; `always_ask` for the second; and `always_allow` for the third. Giving the second tool `auto` would be a mistake, because that policy lets the server run a call with no approval. An untrusted MCP server should not get `always_allow`.